A Zoom Meeting SDK Linux bot needs several credentials, according to the `meeting-sdk/linux` skill of the partner-built Zoom plugin in anthropics/knowledge-work-plugins. The first is the Client ID and Secret of a Zoom Meeting SDK App, created at the Zoom Marketplace (marketplace.zoom.us). The second is a JWT token generated from that Client ID and Secret. For external meetings, the bot also needs either an OBF token or a ZAK token, obtained through the REST API. For raw recording, a Meeting Recording Token is optional and is available through the API operation `meetingLocalRecordingJoinToken`.